The retention time of a message thread is assigned by the API, not by the developer. Each time the Claude Messages API stores a response on a thread (its beta feature for briefly holding a conversation server-side), it sets how long to keep that thread. The time might be longer than the 5 minutes you should plan for, never exceeds 1 hour, and might differ between one response and the next. Applications shouldn't rely on getting the longer time.